A contracts team may already have written down who approves what, in an escalation matrix, an approval thresholds document or a delegation of authority. Asking for that document, pasted or linked, is Claude's opening move in the escalation portion of the commercial-legal plugin's setup interview. A team-level or department-level policy is the one wanted as a baseline, with an individual's own overrides gathered apart from it. This roughly 1-2 minute stretch is Part 3 of the cold-start-interview skill in Anthropic's claude-for-legal repository on GitHub.